**My managed agent's web tool has `example.com` in `allowed_domains`, and the limited environment's `allowed_hosts` has `*.example.com`. The session started with no error, yet nothing comes back from `example.com`. Bug?**

This is how Claude Managed Agents (beta) handles that pairing. The check at session creation treats `example.com` as falling within `*.example.com`, so the session is created. When the tool runs, though, the wildcard in `allowed_hosts` matches subdomains only, so it returns nothing from the bare `example.com`.

If the agent needs the site and all its subdomains, put both forms in the environment's networking config:

```python
"networking": {
    "type": "limited",
    "allowed_hosts": ["example.com", "*.example.com"],
},
```